A data engineer building an internal dashboard lists Claude exports by date, but every row looks identical. Her manager asks which of them held conversations and which held Workbench data, and she has been guessing.

The Compliance API activity feed (`GET /v1/compliance/activities`) carries this detail in an optional `export_type` field on three activity types: `org_data_export_started`, `org_data_export_completed` and `org_data_export_accessed`. Its value is `"conversations"`, `"workbench"`, `"unspecified"` or null. On a completed activity it names the data set that was exported, and on an accessed activity it names the data set that was downloaded.

Her parser has to tolerate gaps. Completed and accessed records written before `export_type` was introduced do not have the field at all, so the dashboard needs a fallback label for a missing value as well as for null and `"unspecified"`.